**Relaying Claude apps gateway telemetry straight to Google Cloud**

To send relayed telemetry to Google Cloud, run Claude Code v2.1.284 or newer on the Claude apps gateway server and make Application Default Credentials available there. Grant their account the roles needed by Google's Telemetry API, `roles/telemetry.writer` being one. Then add a destination in `gateway.yaml` pointing to `https://telemetry.googleapis.com`, and set the `cloud.region`, `service.instance.id`, and `gcp.project_id` resource attribute labels. The field that tells the gateway to use Google credentials for that `telemetry.forward_to` entry is `auth`, with the value `{ google: {} }`.

```yaml
telemetry:
  forward_to:
    - auth: { google: {} }
      url: https://telemetry.googleapis.com
```